**Usage and Cost API versus OpenTelemetry spans**

The Usage and Cost API is the tool for accounting on Claude API usage, and span-based cost views should be reconciled against it. Claude's OpenTelemetry spans (beta) are unsuitable for billing for two reasons. The API delivers spans to a Console telemetry destination at least once, so duplicates happen. Spans also go missing when a destination is disabled or when your sampler leaves a trace unsampled. Token attributes on spans remain usable for cost dashboards.